The key that signs agent tokens has to be carried over by hand when self-hosted Claude Managed Agents is upgraded on Docker Compose with agent identity in use. It lives in a directory called `agent-identity`. Two steps recur per upgrade. First, `cp -a` that directory into the new release's Compose directory, running the command with `sudo` when it is root-owned. Second, open the new `docker-compose.yml` and reapply the change you made earlier under `volumes:`.